The session event stream in Claude Managed Agents (beta) is a server-sent events (SSE) connection that reports activity in one session, such as messages from the agent. It starts delivering at the moment it opens, and events that occurred earlier are not delivered on it. The Go SDK opens the stream with `StreamEvents`:

```go
stream := client.Beta.Sessions.Events.StreamEvents(ctx, session.ID, anthropic.BetaSessionEventStreamParams{})
defer stream.Close()
```

A loop over `stream.Next()` therefore sees only what the session did after this call.